# Briefing: The CoCounsel Legal Connector for Claude

**Subject.** Thomson Reuters has a connector called CoCounsel Legal in the Claude marketplace. Adding it makes Thomson Reuters CoCounsel Legal available within Claude.

**Positioning.** The listing presents CoCounsel Legal as "fiduciary-grade agentic AI" and says that it is built on two foundations, the authority of Westlaw and the guidance of Practical Law.

**Status.** The connector is a pilot. Under its terms, all or part of it may be modified, suspended, or withdrawn at any time, and no notice is required.

**Contract position.** Two sets of terms apply. The "Agreement" is the organization's own agreement with Thomson Reuters for CoCounsel Legal, and the "Usage Terms" are the terms published on the connector's listing page. A person who installs, enables, or uses the connector accepts these terms for their organization. A person unwilling to accept them is told not to use it.

**Point for teams that build AI systems.** The Usage Terms bar two kinds of reuse of Thomson Reuters content in AI development:

- The content must not be used to train, fine-tune, or improve any AI or machine-learning model.
- It must not serve as a knowledge base, index, embeddings store, or retrieval or inference source for any AI system. Retrieval-augmented generation is expressly included.

Indirect routes are covered as well. The bar holds whether a user acts directly or through a tool, agent, model, or interface, including a model context protocol (MCP) connection.